**My debugging agent needs to see network traffic. Where's the switch?**

*Using Claude's browser toolset to chase a failing request in our web app.*

It's the `configs` map on the tool entry. The Claude API's browser use tool has a `read_network` member that is disabled by default, as are `read_console` and `file_upload`. Name the member in `configs` and enable it:

```json
{
  "type": "browser_toolset_20260801",
  "configs": {"read_network": {"enabled": true}}
}
```

Two conditions should hold first. Your executor, the code that performs Claude's actions in the browser you run, must implement that member, and the task must need it. Chasing a failing request justifies `read_network`. It gives no reason to turn on `file_upload`, so leave that one at its default.